**Two status codes to expect when delivering async results on a thread**

Code that delivers async tool results to a message thread in the Claude Messages API can meet two different failure statuses. One is 400, used for invalid async tool requests such as a missing wait tool. The other is 404, which a request sending a result on a thread can also get. That 404 error is named `thread_not_found`, so a handler that checks only for `invalid_request_error` would miss it.